A conference organizer built an agent for answering attendee questions about this year's event. The event has ended, and the developer wants to stop new conversations from starting. A few wrap-up tasks are still in progress, and she doesn't want to cut them off.

Archiving in Claude Managed Agents (beta) fits this. An agent is a reusable configuration that each session references by ID. Once the agent is archived, new sessions cannot reference it, while existing sessions continue to run, so the wrap-up tasks carry on. The agent also becomes read-only, and the API rejects updates to it.

Archiving cannot be undone. If the organizer hopes to edit the same agent and start sessions from it for next year's conference, archiving would rule that out permanently, so it doesn't work as a temporary pause.